**Q: What should I already know before trying the Claude Cookbook recipe on finding tools with embeddings? I've only written small scripts so far.**

The recipe "Tool search with embeddings" lists two areas of required knowledge. The first is Python fundamentals: you should be comfortable with functions, dictionaries and basic data structures. Dictionaries come up early, since every tool in the recipe's library is defined as one. The second is a basic understanding of Claude tool use, the mechanism by which you describe functions to Claude so that it can call them. If tool use is unfamiliar, the recipe recommends reading the Tool Use Guide first.